**Q: Got JSON-RPC error -32021 from an MCP server. Meaning?**

In SEP-2575 ("Make MCP Stateless", Final, created 2025-06-18), `-32021` is `MISSING_REQUIRED_CLIENT_CAPABILITY`. The Model Context Protocol server needed a capability that your request did not declare in `clientCapabilities`. Read `error.data.requiredCapabilities`, of type `ClientCapabilities`, to see what the server requires to process the request. On HTTP the status is `400 Bad Request`. The TypeScript shape is:

```ts
export const MISSING_REQUIRED_CLIENT_CAPABILITY = -32021;

export interface MissingRequiredClientCapabilityError extends Omit<
  JSONRPCErrorResponse,
  "error"
> {
  error: Error & {
    code: typeof MISSING_REQUIRED_CLIENT_CAPABILITY;
    data: {
      requiredCapabilities: ClientCapabilities;
    };
  };
}
```

That is the definition as accepted in the SEP. The current MCP specification is the authority if anything changed afterward.